**Taking a public chat artifact offline is one-way**

Cutting off access to a published Claude chat artifact (a legacy artifact on Free, Pro, Max, or Ultra plans) doesn't work as a temporary pause. The information it saved, in both personal and shared storage, is deleted for good, and that artifact can never be published a second time. If you want to share the work afterward, you have to build a new artifact. The button that does all of this is "Unpublish."